Claude Platform on AWS has client-side fallback in beta on the Messages API. This is the SDK middleware that takes a request one Claude model refused and tries the next model you configured. It's available there for Claude Fable 5.2, Claude Fable 5.1, Claude Fable 5, Claude Opus 5.6, Claude Opus 5.5, Claude Opus 5, Claude Sonnet 5.6, Claude Sonnet 5.5, and Claude Haiku 5.5. The list includes no Claude Mythos model.